A weather data vendor runs its forecast tools in an east cluster and a west cluster. The developer loaded new signing files into the east one and assumed that the west would follow.

It won't. With a Helm-installed Claude Enterprise MCP tunnel, replacing a certificate authority (CA) that you supplied is work you repeat in each cluster. After the new CA is added to the tunnel, go to the directory that holds the new `ca.crt` and `ca.key` and create a Secret under a name that isn't already used, such as `tunnel-ca-2`:

```bash
kubectl -n mcp-tunnel create secret generic tunnel-ca-2 \
  --from-file=ca.crt --from-file=ca.key
```

Next, write down the name that `certificates.caSecret` currently holds, and only then set it to the new name. Going back and the final cleanup both rely on that record. If the install isn't called `mcp-tunnel`, substitute its name.